**Campaign Mode Pattern (Zoom plugin, Contact Center)**

The Campaign Mode Pattern is a five-step procedure for Zoom Contact Center in the partner-built Zoom plugin from Anthropic's knowledge-work-plugins repository:

1. Fetch campaigns with campaign API key.
2. Pick channel from `translatedCampaignChannels`.
3. Create channel item with `useCampaignMode=true`.
4. Launch service UI.
5. Release conflicting channel services when switching channels.

The final step applies whenever the integration moves from one channel to another.